**How to ask Palmate for a change from Claude**

The Palmate plugin in the Claude marketplace lets users read their chatbot projects, conversations and statistics from Claude and run their WhatsApp templates and campaigns. It also lets them ask Palmate for changes. Such a request is called a change request, and the plugin provides one command to make it and another to follow it.

1. **Add the plugin.** The Palmate listing in the Claude marketplace has an "Add to Claude" link, which opens in a new tab.

2. **Decide what should change.** A change request concerns your bot or your project. Because the plugin can read your chatbot projects, conversations and statistics, you can look through that material from Claude before you settle on what to ask for.

3. **Make the request.** Use this command:

```
/change-request
```

The listing describes it as "Ask Palmate for a change to your bot or project (a change request)". The command is a way of asking, and Palmate is the party being asked for the change.

4. **Follow up.** To see where your requests stand, use the second command:

```
/request-status
```

Its listed purpose is "Check the status of your Palmate change requests".

The two commands divide the job between them. A new request to Palmate goes through `/change-request`, while `/request-status` reports on the change requests that you have made.